On a two-person startup team, nobody has time to read a freshly built feature three times, once for tidiness, once for bugs and once for house style. Phase 6 (Quality Review) of the `/feature-dev` workflow in Anthropic's Feature Development Plugin splits that job. Its goal is code that is simple, DRY, elegant and functionally correct. To get there, it launches 3 `code-reviewer` agents in parallel, each with a different focus. The first looks at Simplicity/DRY/Elegance, meaning code quality and maintainability. The second covers Bugs/Correctness, meaning functional correctness and logic errors. The third handles Conventions/Abstractions, meaning project standards and patterns. The `code-reviewer` agent is the plugin's reviewer for bugs, quality issues and project conventions, and Phase 6 triggers it automatically.